Set Workspace Rate Limits accepts an override that is larger than the organization's limit for the same limiter type. This endpoint of Claude Platform's Rate Limits API (not available on Claude Platform on AWS) stores the value as sent, but enforcement uses whichever is lower, the workspace override or the organization's limit. A successful response therefore doesn't prove the stored number is the one enforced. Compare each `value` with `org_limit` in the response, which shows the organization's value.